**Troubleshooting: model calls fail after upgrading self-hosted Claude Managed Agents**

*Applies to:* upgrades from release 0.16.0 or earlier in which a proxy or model gateway sits between your server and the inference provider, the service that answers model calls.

Four causes are worth checking when the new release's model calls fail.

**The proxy inserts `cache_control`.** A proxy that adds `cache_control` to model calls can make them fail under the new release. Turn that behavior off in the proxy.

**The proxy filters requests to the Claude API.** A filtering proxy has to let two things through: the `anthropic-beta` header and the `thinking.block_binding` field. Allow both. When changing the filter isn't possible, the fallback is to turn off earlier thinking.

**The gateway refuses streaming.** If your model gateway is of the `anthropic-messages` kind and it rejects streaming, set `inference.gateway.streaming` to `false`.

**The gateway refuses web tools.** If an `anthropic-messages` gateway rejects web tools, delete every `web_tools` setting. This fix affects agents in two different ways:

- An agent that names a web tool and leaves that tool on is refused by your server.
- Any other agent loses the web tools, and no error is raised.

The second effect is easy to overlook, since an agent that had web tools without naming them gets no error to signal the loss.

The first two fixes are made in the proxy, apart from the earlier-thinking fallback. The last two are changes to your Claude Managed Agents settings, which by default belong in the new release's files.